**Memo to a security research group: Claude Mythos 5.2 or Claude Fable 5.2**

You asked whether the group should plan around Claude Mythos 5.2 and what to budget for it.

The two models have the same capabilities, specifications and pricing. The difference is who can use them. Claude Mythos 5.2 is offered only to organizations verified through one of Anthropic's verification programs, and the Cyber Verification Program is one example. There are two ways to request access: apply to the program that covers the use case, or contact the account team.

Because the specifications match, the Claude Fable 5.2 figures serve for planning. Claude Fable 5.2 (`claude-fable-5-2`) was released on November 9, 2026. Its status is Active (latest), and it will be retired no sooner than November 9, 2027. It is made for demanding reasoning and long-horizon agentic work: agent sessions lasting hours, deep research with many steps, and analysis that ends in a finished document, spreadsheet or deck.

Two details matter for long sessions.

First, Claude Fable 5.2 runs adaptive thinking, in which the model decides how much to think, and this mode is always on. The effort parameter steers it and defaults to `high` on the Claude API. Scripts carried over from Claude Opus 5.6, Claude Sonnet 5.6 or Claude Haiku 5.5 come from models that default to `medium`.

Second, prompt caching has three prices on Claude Fable 5.2. Writing to the 5-minute cache costs $10 per million tokens, writing to the 1-hour cache costs $16, and reading costs $0.20, or 2.5% of the $8 base input price. A 500,000-token body of logs therefore costs $8 to write for one hour and $0.10 for each full read.